**Q: How do I make Terraform check that it's in the right Anthropic workspace, not just the right organization?**

Add `workspace_id` to the provider block. On the Claude API, the Anthropic Terraform provider treats this argument as optional, and it pins the workspace next to the required `organization_id`:

```hcl
provider "anthropic" {
  organization_id = "00000000-0000-0000-0000-000000000000"
  workspace_id    = "wrkspc_00000000000000000000000"
}
```

Copy the ID from Workspaces in the Claude Console (https://platform.claude.com/settings/workspaces). With both arguments set, the provider checks the workspace as well as the organization. A block that uses an organization-level credential such as an Admin API key can't set `workspace_id`.